Couples using a wedding planning assistant talk to it for a year about venues, guest lists and menus in a single thread. To keep the thread from outgrowing the context window, the developer deletes the oldest messages, and the assistant forgets which caterer was ruled out.

Summarizing earlier context instead of dropping it is what the compaction API on the Claude API is for. Anthropic launched it in beta on February 5, 2026, providing server-side context summarization for effectively infinite conversations. Server-side means the summarizing happens on the API side, so the developer does not have to maintain trimming or summary code in the app.

At launch the compaction API was in beta and available on Claude Opus 4.6. It is separate from client-side compaction, which was added to the Python and TypeScript SDKs on November 24, 2025 for use with `tool_runner`.